**Q: Where do I study for a Claude cert exam?**

Preparation courses for the Claude certifications are available in the Anthropic Partner Academy. The certifications in question are the role-based ones that Claude Partner Network members can earn: Claude Certified Associate: Foundations, Claude Certified Developer: Foundations, Claude Certified Architect: Foundations, and Claude Certified Architect: Professional.

It helps to keep the course provider and the exam provider apart. The Anthropic Partner Academy is where the certification preparation courses are found, whereas the exams themselves are proctored, identity-verified and delivered through Pearson Professional Assessments.